**"The stack", "the tunnel deployment", "your deployment": are these three different things in Claude Platform MCP tunnels? I'm getting lost.**

They are one thing. Those phrases, along with "the MCP tunnel stack", are aliases for the tunnel stack, which is the pair of containers you run inside your network to attach to a tunnel: the proxy (Anthropic's routing component) and cloudflared (Cloudflare's outbound connector). A stack serves a single tunnel. For availability, you replicate that stack across hosts. With programmatic access, the mode that provisions credentials through Workload Identity Federation, a setup component also runs, but it runs alongside the stack and isn't one of its two containers. MCP tunnels on Claude Platform are in research preview and require requesting access.